# How to add Gong as a connector in Claude Tag

These steps are for an admin who wants Claude Tag to have access to Gong. Part of the work happens in Gong and part in Claude's organization settings.

1. Have a Gong technical admin generate an access key and an access key secret. Gong ties the key to the admin who created it, so do this from a dedicated admin account where possible. Gong describes the process at https://help.gong.io/docs/receive-access-to-the-api.
2. While in Gong, open **Company Settings > Ecosystem > API** and copy your company's API base URL. Every company gets its own, in a form like `us-46459.api.gong.io`.
3. Go to **Organization settings > Claude Tag > Claude's connectors**, click **Add**, and select **Gong**.
4. Put the Gong access key in **Claude's access key** and the secret in **Claude's access key secret**. The third field, **Allowed websites**, arrives preset to `api.gong.io`.
5. Switch to the form's **Advanced** tab and enter the base URL from step 2 under **Allowed websites**.
6. Decide where the connector should apply before going further. The first credential added for a service from the **Claude's connectors** tab is on in every workspace and channel from the moment it is saved. If this is your first Gong credential and you want it to reach fewer places, settle that now, ahead of saving.
7. Click **Connect**, which saves the connector.